**`anthropic.tool_use` versus `anthropic.custom_tool_use`**

*Two tool span prefixes in our Claude Managed Agents traces. Is one a legacy name for the other?*

No, the prefix tells you who ran the tool. A span is one step in an OpenTelemetry trace.

When the API runs a tool, the span is `anthropic.tool_use <name>` and sits inside the agent's turn span. A shell call appears as `anthropic.tool_use bash` with `gen_ai.tool.name = bash`.

When the Anthropic SDK's session tool runner, which runs custom tools in your application, does the work, the span is `anthropic.custom_tool_use <name>`, such as `anthropic.custom_tool_use list_issues`. It comes after the turn, since the request for a custom tool ends that turn. The SDK emits this span, so you get it only with SDK tracing set up.